**Q:** In a HIPAA-ready organization migrating Claude Desktop from a cloud provider to Claude Enterprise, turning a user's memory setting on sends project memory to their Claude account like anywhere else, doesn't it?

**A:** No. In a HIPAA-ready organization, a migrated project's memory doesn't go to the user's Claude account, whether the memory setting is on or off. Other organizations work differently where Anthropic has turned on memory migration and **Chat and Cowork unified** is on. There, when Claude Desktop moves a migrated project to the user's account with memory on, the project's memory goes with it. With memory off, it stays on the computer unless Anthropic enables a later upload. Neither route to the account applies when the organization is HIPAA-ready.